`quickstart-linear-assistant-env` is the environment name used by the Linear × Claude Managed Agents quickstart. Environment names are unique per workspace, so `ant apply` fails with 409 if someone already created it there, usually through an earlier run of the quickstart's old `agents/setup.sh`. The environment is created first, so the agent is not created either, and `ant apply` can't adopt an existing resource. One fix is to change `name` in `environments/linear-assistant.yaml` and rerun `ant apply agents environments`. To reuse the existing environment, delete that file, set its ID as `CLAUDE_ENVIRONMENT_ID` in `.env`, and run `ant apply agents`.